Two tickets sit side by side at a company that sells an interior-design moodboard assistant to studios. One tags every Claude request with the studio it serves. The other offers qualifying studios a plan where requests aren't retained. The project manager has marked them as blocking each other.

The first ticket is user profiles, whose IDs identify the end customer on a request. The second is zero data retention (ZDR), which a company offers to eligible business end customers after accepting terms. The tagging ticket can ship now, because creating user profiles and sending their IDs doesn't require those terms.

Finishing the second ticket changes nothing for the profiles. When ZDR applies to a studio's requests, the user profiles themselves remain outside its coverage. A profile also doesn't make a studio eligible for ZDR, so eligibility needs its own check.